Ibrahim, a platform engineer at a shipping company, wants to see the add-ons that Anthropic itself builds for its terminal coding assistant. He has the tool's main GitHub repository open and is trying to work out where that development happens.

Anthropic's plugins for Claude Code, its agentic coding tool, are developed in a different repository: anthropics/claude-plugins-official, found at https://github.com/anthropics/claude-plugins-official. The README of anthropics/claude-code has a short Plugins section that sends readers there, and it also points to a plugins directory for more about plugins.

Two repository names are therefore worth keeping apart. The anthropics/claude-code repository carries the README with install commands and is where GitHub issues about Claude Code can be filed. The claude-plugins-official repository, under the same anthropics organization, is where Ibrahim should look for Anthropic's plugin development.